A shop operations lead trying out a back-office assistant types "yes, go ahead" into the chat and is puzzled that the markdown is still waiting. A colleague's one-shot run left its changes waiting too.

Both outcomes are expected in the console of `merchant_agent_sdk`, from Anthropic's anthropics/commerce-agents repository. Merchant writes are staged until a person approves them, and in interactive mode the console is the approval host. After each turn it asks `y/N` for every change that turn staged, and `apply_change` succeeds only for a change approved at that prompt. To let a typed approval count, start the console with `--no-host-approval`, which sets `require_host_approval=False`:

```bash
python merchant-agent/runtime-agent-sdk/main.py --no-host-approval
```

With `--once`, there is no prompt to ask on, so whatever the turn stages stays staged.